A failed final check can tempt a team to mine that check's results for a variant that passes. When reducing the cost of a Claude app against an eval, that move is off limits: the right response is an honest report of the best gated configuration, with no new search on the confirm data. A passing check means the team ships. The check in question is the joint confirm, and this pass-or-report logic is the search's overall stopping rule.